**Adoption checklist: three questions Magnific's Claude rollout answered**

Magnific is an AI creative platform whose Magnific Agent runs on Claude. Anthropic's case study of the company can be read as answers to three questions about putting a new model into production.

**1. Will internal reviewers approve it?**
At Magnific, two things cleared Claude with Legal, the data protection officer and Finance. One was zero data retention. The other was the option to run Claude on Vertex AI through the Google Cloud agreement Magnific already had.

**2. How much engineering does the switch take?**
All Magnific teams call models through the company's own internal AI gateway. Making Claude Opus the default was therefore a configuration change. Francisco Castro, VP of Engineering, explained: "Claude sits behind our existing AI gateway, so a new integration takes days, not weeks." He also said, "Enabling a new Claude model for every team is now an infrastructure-as-code change." The gateway keeps every team on the latest Claude models.

**3. Do results improve?**
Magnific's first evaluation round after moving its agent to Claude showed gains on three task measures, reported without a specific Claude version:
- Fully end-to-end completion of multi-step tasks went from 18% to 45%, or 2.5x more.
- The average share of steps completed went from 77% to 91%.
- Users got what they wanted in 82% of tasks, up from 68%.

The case study adds that more briefs now come back as finished work, without manual rescue.